A product designer is building a tutoring app with a named character and separately wants a one-off review of her investments. She asks whether both jobs call for telling the AI who to be. Anthropic's "Best practices for prompt engineering for 2026" says role prompting, which assigns a persona in the prompt, might help in three cases: when consistent tone is needed across many outputs, when an application requires a specific persona, and when domain expertise framing is wanted for complex topics. Her tutoring character falls under the second case.

For the investment review, the article offers an alternative that it calls often more effective than assigning a role: being explicit about the perspective wanted. Its example is "Analyze this investment portfolio, focusing on risk tolerance and long-term growth potential". That wording names what the analysis should concentrate on without any persona.